**Q: A colleague told me the citations most likely to be made up in a marketing-claims-review draft are the very precise ones, like subsection letters. Is she right?**

She is, according to the skill itself. The marketing-claims-review skill, part of the product-legal plugin in Anthropic's claude-for-legal repository, says pinpoint citations carry the highest fabrication risk. By pinpoint citations it means specific subsection letters, CFR subpart references and case paragraph numbers. When such a citation comes from model knowledge, the skill has Claude tag it `[verify-pinpoint]`, and it says citations with that tag should always be verified against a primary source. The other two model-knowledge tiers are `[settled]` and `[verify]`.